The bot authentication guide for the Zoom Meeting SDK, part of the partner-built Zoom plugin in Anthropic's knowledge-work-plugins repository, includes a timeline of authentication changes. Its first row, labelled "Now", describes the starting state for bots: JWT signatures are required and ZAK tokens are optional. A JWT signature is generated server-side from the SDK Client ID and Client Secret and authenticates the application to use the Meeting SDK. A ZAK (Zoom Access Key) token is a short-lived credential proving that the bot is authenticated as a specific Zoom user. Later timeline rows are dated November 2025 and February 23, 2026.